A Terraform configuration that needs details about one member of an Anthropic organization, such as that person's email, name or role, can get them from the `anthropic_organization_user` data source. This data source ships with the Anthropic Terraform provider, which is beta pre-release software. Running `terraform init` installs the provider from the Terraform Registry for any configuration that declares this address:

```hcl
source = "anthropics/anthropic"
```

No other address is official, and a provider installed from somewhere else could read your Anthropic credentials.